A team running a travel-planning assistant assumed the server now remembered each conversation, so they deleted their local transcript store. Then a customer came back after lunch, the next request failed with a 404, and there was nothing left to resend.

The team was using message threads, the Claude Messages API beta (`message-threads-2026-08-12`) that stores a conversation briefly on the server. A thread is best-effort and expires 5 minutes after its last request, and no API exists to read one back. When you send the `thread` field yourself, your code must hold two things: a full copy of the conversation and the latest response `id`.

```python
from anthropic.types.beta import BetaMessageParam

history: list[BetaMessageParam] = []  # the whole conversation
previous_id: str | None = None        # latest response id
```

The `id` lets the next request continue the thread. The history is what your code sends in a new create request when the thread can't be continued.